The "Allow a quality drop" option widens what `/claude-api latency-optimize` keeps after testing a Claude application. Faster changes that score lower on the project's eval stay in the results; a smaller model or lower effort might be among them. Each such change is reported with its score and its time next to today's, and the developer picks what to apply.